The ambiguous register is the list that the customer-inquiry-intake skill in Anthropic's Claude for Manufacturing plugin keeps for fields on which two sources disagree. Every entry records the line, the field, every value found with its source, and why the difference matters. The skill's registers reference gives this example: "Required delivery: 3 November on page 1, "week of 10 November" on page 2. A week decides whether current shop load can absorb it."